**Anatomy of a tunneled MCP server's address**

The URL of a private Model Context Protocol (MCP) server behind an MCP tunnel, a research preview feature of Claude Platform, has a host and a path that come from different places.

The host is `<subdomain>.<your-tunnel-domain>`. Anthropic's proxy, the routing component that runs in your network, uses the hostname to send each request to the correct upstream MCP server.

The path has nothing to do with the tunnel. The proxy forwards it untouched, so it must be the one the upstream server expects. A FastMCP server on the `streamable-http` transport serves at `/mcp`. Other servers might use `/` or a custom path, which their own documentation gives.

In the Claude Console, an agent in Claude Managed Agents takes the two parts separately. After selecting the tunnel, you enter a **Subdomain** and a **Path**, and the **Resolves to** line displays the exact URL.

In the Messages API, you write the full address yourself. This Python SDK call to `claude-opus-5-6` uses the subdomain `echo` and the path `/mcp`:

```python
import anthropic

client = anthropic.Anthropic()

response = client.beta.messages.create(
    model="claude-opus-5-6",
    max_tokens=1000,
    messages=[{"role": "user", "content": "Use the hello tool to greet tunnel."}],
    mcp_servers=[
        {
            "type": "url",
            "url": "https://echo.YOUR_TUNNEL_DOMAIN_HERE/mcp",
            "name": "echo",
        }
    ],
    tools=[{"type": "mcp_toolset", "mcp_server_name": "echo"}],
    betas=["mcp-client-2025-11-20"],
)
```

The word `echo` plays two roles in this request. Inside `url` it is the subdomain that the proxy routes on. As the server's `name`, it is the value that `mcp_server_name` in the `mcp_toolset` tool matches. The request must be made in the workspace where the tunnel was created.